**Protecting the Managed Agents database password from an impostor host**

A host that poses as your database can collect the password that self-hosted Claude Managed Agents uses to connect. During the upgrade to 0.20.0, review each password-based connection string, leaving the Compose stack's own string as it is. Either of two options addresses the risk. If SCRAM authentication is supported by the database and by any pooler you use, you can choose this one:

```
require_auth=scram-sha-256
```

Where that support is missing, use the other:

```
sslmode=verify-full
```